A solar panel installer's developer rewrites a small HTTP wrapper that manages Claude's setup in the company's Slack. After the rewrite, half of her test runs end in `401` and the rest in `404`, depending on which config file loads.

Each config drops one of the two headers that the Claude Tag API needs. The API, in beta for Claude Enterprise organizations only, reads an Enterprise Admin API key from `x-api-key`, and it answers `401` when that header is absent or holds a key it doesn't recognize. Leaving out the beta header produces `404` from every endpoint instead.

```text
x-api-key: <your Enterprise Admin API key>
anthropic-beta: experimental-claude-tag-2026-10-21
```

She sets both headers in one shared place. If every endpoint still returns `404` with the beta header present, the remaining cause is that the API isn't enabled for her organization.